Getting a graded CSV or report out of a Claude Managed Agents (beta) session involves a wait and a fetch. The client waits for the session to go idle, then asks the Files API for the files, passing `scope_id=session.id`. Outcome work has no separate delivery path, because this is the standard session-outputs mechanism. Unless the sandbox is self-hosted, in which case the directory does not exist, the location the agent writes those deliverables to is `/mnt/session/outputs/`.